Claude Opus 5.5 never produced a turn longer than 64,000 tokens in Anthropic's repository-task runs with a 128,000-token output cap (the per-turn token limit). Its longest turn was about 61,000 tokens. The two Fable models passed that length only a few times: Claude Fable 5.1 on 2 of 14,331 turns, and Claude Fable 5.2 on 7 of 17,750.